Leila left a Claude Code session running on her office desktop and is steering it remotely from another device. She wants to use a slash command she relies on when building her chatbot, and it won't run from there.

The command is `/claude-api`, and her second device is acting as a Remote Control client, meaning an app connected to a Claude Code session through Remote Control. Claude Code 2.1.285 changed `/claude-api` so that it can no longer be run from Remote Control clients. The refusal she sees is that change at work.

The restriction concerns where the command is issued from. To use `/claude-api` on version 2.1.285, Leila has to run it from somewhere other than a Remote Control client, so that step waits until she is back at the session itself.